Crew rosters at a ferry operator feed a script that removes seasonal deckhands from the company's Claude Enterprise organization each autumn. Its author has just been deprovisioned through the identity provider, and the developer who inherited the script has blocked out a weekend for the outage she expects.

No outage is coming from that departure. The script authenticates with an Admin API key, and such keys belong to the organization, not to the individual who created them. A key created in claude.ai also does not expire. Removing the creator from the organization, or deprovisioning them through the identity provider, ends that person's own access and leaves their keys working.

The weekend is better spent on replacement, because the secret still works for anyone who kept a copy. She creates a new key, switches the script to it, and then deletes the old key.